A guest who joins a board meeting for one agenda item only should appear in the minutes with attendance marked as limited to that item. Guests here include investment bankers, auditors, other advisors and outside counsel, the last recorded with name and firm. Members of management, for example a CFO, CAO or CTO, typically go in a list apart from the directors. This handling of non-director attendees is set out in the board-minutes skill of Anthropic's corporate-legal plugin.